**Imports that no longer resolve**

Mei Ling uploads plugins from a PHP build step that uses the beta calls. It handles specific failures, such as a name already in use or a scan still running. Following an upgrade, several imported class names can't be found.

Version 1.21.0 of the Anthropic PHP SDK (2026-12-14), which brought plugins outside beta, renamed these for beta callers. The errors and details types for the following lost their Beta prefix and moved out of the beta namespace:

- `plugin_name_taken`
- `registration_pending`
- `scan_failed`
- `scan_pending`
- `skill_name_taken`
- `unsupported_charset`

Mei Ling drops the prefix and imports the types from outside the beta namespace. She also reviews the code that handles a plugin's installation setting, because its target no longer has an `organization_member` variant as of that release.